Text editor tool support among Claude 4-series models covers six model IDs. The tool is the Claude Platform feature that lets Claude view and modify text files. Four of the six are Opus models: claude-opus-4-8, claude-opus-4-7, claude-opus-4-6 and claude-opus-4-5-20251101. One is a Sonnet model, claude-sonnet-4-6, and one is a Haiku model, claude-haiku-4-5-20251001.